The `HTTPS_PROXY` address of a Claude Enterprise MCP tunnel deployed with Helm identifies the network's forward proxy, and it should contain no credentials. Both the pod spec and the Helm history store the address. Where the forward proxy demands credentials, the preferred solution is a rule that lets the tunnel stack pass without presenting any.